The Claude Tag gateway sample forwards the query string of a proxied request exactly as it was received. Repeated parameter names, their order and their encoding all reach the downstream service unchanged. The only alteration is percent-encoding of characters that a URL cannot carry. The gateway neither reads nor checks the query, so validating it is the job of the downstream service.